**Q: My MCP client got `truncated: true` back from an events server. How do I find out why?**

You can't tell from the flag itself. In the MCP Events extension (SEP-3415, created 2026-10-05, status Final), a cursor is an opaque, server-managed string that marks a position in the event stream. `truncated: true` is the single signal that the server began delivery from a position later than the cursor you supplied, so events were skipped.

Three causes can produce it, and they are not distinguished on the wire:

- Your cursor fell outside the upstream system's retention window.
- The `maxAgeMs` floor advanced past your cursor. `maxAgeMs` is the optional parameter that bounds replay to `now − maxAgeMs`.
- The server applied its own replay ceiling.

All three look identical to the client.